**`-32603` `Call handle error` (Zoom MCP Server)**

`Call handle error`, returned with code `-32603`, is one of the MCP protocol errors catalogued by the partner-built Zoom plugin in its `zoom-mcp` error reference. It is attributed to either a missing required parameter or a failure in server-side call handling. The suggested response is to re-check the required arguments against the live schema of the tool and then retry the call.